While tidying a law clinic's software setup, an IT administrator finds a skill file for forms that contains no workflow, only a pointer to somewhere else. He wonders whether the file is broken or was copied incompletely.

The file is intact. It is `legal-clinic/skills/form-generation/SKILL.md`, part of the Claude for Law School Clinics plugin in Anthropic's anthropics/claude-for-legal repository on GitHub. The `form-generation` skill is deprecated, and its description says why the file remains: "Kept as a redirect for migration." It sends people to `/draft`, the command that took over form population.

The frontmatter, the block of settings at the top of the file, includes these lines:

```yaml
name: form-generation
user-invocable: false
```

The setting `user-invocable: false` marks the skill as one that users do not run themselves. The administrator can tell students and professors to use `/draft [document type]` instead.